The in-app web flow pattern is the approach that the Zoom plugin's Team Chat OAuth setup example marks as recommended for browser demos of the Zoom Team Chat API. It keeps every part of the OAuth flow inside the application, from the user's first click to the stored token. The stated reason is to avoid manual copy/paste mistakes. The example belongs to the partner-built Zoom plugin in the anthropics/knowledge-work-plugins GitHub repository.